**Q: I heard that once our organization has the HIPAA configuration applied, Claude Code drops auto mode completely. Is that true?**

No. According to the HIPAA settings example README in the anthropics/claude-code GitHub repository, Claude Code sessions start in Manual mode when the HIPAA configuration is applied, and auto mode stays available. Auto mode is the mode in which a classifier reviews each action in place of a person. What changes is the starting mode, not whether auto mode exists. The example file `settings-hipaa.json` includes an `autoMode` key that keeps the built-in auto mode rules in force. An organization that wants auto mode removed has to set `disableAutoMode` to `"disable"`, and the README advises keeping `strictPluginOnlyCustomization` in that case.